**Q: Owner type and reach on Claude plugins: allowed values?**

These are two separate string types in the Claude platform's beta organization Plugins API. `BetaPluginOwnerType` has two values, `"organization"` and `"user"`. `BetaPluginReach` has three, `"contained"`, `"privileged"` and `"remote"`.

```
BetaPluginOwnerType = "organization" or "user"
BetaPluginReach = "contained" or "privileged" or "remote"
```

Watch the spelling of the second owner type. The API's endpoint descriptions speak of organization-owned and member-owned Plugins, but the owner type has no value spelled member; its two strings are `"organization"` and `"user"`.